**Q: If I restore our self-hosted Claude Managed Agents database from last night's backup, the agents I paused this morning stay paused, right?**

No. A restore returns the database to its state at backup time, which undoes every pause, forced stop, archive, and delete made after the backup. An agent that you paused this morning comes back unpaused unless it was already paused in the backup.

The safe approach is to keep sandboxes from starting until you've repeated those actions: restore the backup, start only the servers, pause the agents again, and start sandboxes afterward. To do this you need an administrator's credential and a terminal set up the same way as for pausing an agent.